A school district's IT specialist has been clicking through hidden folders on a teacher's Windows laptop, looking for wherever the Office assistant keeps its chats.

Claude for M365 keeps its stores under `%LOCALAPPDATA%\Microsoft\Office\16.0\Wef\webview2`, in folders whose names start with `https_pivot.claude.ai_0`. With every Office app closed, this PowerShell command, run as the user, finds them:

```powershell
Get-ChildItem -Recurse -Depth 8 -Directory -Force "$env:LOCALAPPDATA\Microsoft\Office\16.0\Wef\webview2" |
  Where-Object Name -like 'https_pivot.claude.ai_0*'
```

The names reveal the format. A store in the older format is a pair of folders ending in `.indexeddb.leveldb` and `.indexeddb.blob`, and the `.blob` folder holds attachments. The WebView2 runtime may instead keep a store in the newer format: a single folder named exactly `https_pivot.claude.ai_0` inside an `IndexedDB` folder. Names ending in `.bak` come from an earlier run of the restore steps.